**Calling Redshift without the AWS CLI**

When the AWS CLI is missing from an agent's runtime, Amazon Redshift Data API actions cannot be issued as `aws redshift-data <action>` with kebab-case flags such as `--cluster-identifier`, even though that command wraps identical shapes. The alternative is to post the JSON requests directly over HTTP and fill the `Authorization` header with the word `placeholder`, which the runtime swaps for a genuine AWS request signature. Claude is directed to work this way by the action reference of the redshift-api skill, part of the redshift plugin in Anthropic's `anthropics/claude-tag-plugins` repository.